To let Claude see which files a folder holds, without loading what is written inside them, point at the folder itself in the Claude Code prompt. Claude then receives a file listing only. The syntax is `@` followed by the directory path, so asking "What's the structure of @src/components?" shows the listing for `src/components` and none of the code in its files.